Seven features of the Claude Office add-in can currently be locked by an admin, each identified by a slug: `addin.access`, `file.upload`, `permission_mode.accept_all_edits`, `permission_mode.dangerously_always_allow`, `skills.authoring`, `thumbs` and `web_search`. To lock them, the admin writes the slugs, which take the `<domain>.<action>` form, as a comma-separated list in the manifest key `disabled_features`. For forward compatibility, an unknown slug in the list is simply ignored. Locking skill authoring looks like this:

```bash
disabled_features='skills.authoring'
```